The commercial-legal plugin's cold-start-interview skill, in Anthropic's claude-for-legal repository, treats a single answer on AI/ML training rights as insufficient. In its words, "Hard no / case-by-case / don't care" is not enough. The reason it gives is that the plugin's review skill runs a seven-point sub-checklist on this clause, and every one of those dimensions needs its own position in the team's playbook. Claude is therefore told to ask through each dimension in turn.